**I already send an `anthropic-workspace-id` header to Claude Platform on AWS. Do I need to look up a different identifier to build the workspace's ARN?**

No, the same value goes in both places. The ARN (the AWS resource identifier for the workspace) has this format:

```text
arn:aws:aws-external-anthropic:{region}:{account-id}:workspace/{workspace-id}
```

Replace `{workspace-id}` with the tagged workspace ID, the `wrkspc_...` string from your header. The `{region}` segment is always populated, and it matches the region that the workspace is bound to, so use that region rather than leaving the segment empty. The service segment is the IAM prefix `aws-external-anthropic`.